`RecordingManager` is the C++ class in the Windows cloud recording example of the partner-built Zoom plugin in Anthropic's `knowledge-work-plugins` repository. Its constructor takes an `IZoomVideoSDK*`, and `OnRecordingStatus()` is called from the delegate, the app's `IZoomVideoSDKDelegate` callback class. The header, up to the end of the public members, reads:

```cpp
#pragma once
#include <windows.h>
#include "zoom_video_sdk_interface.h"

USING_ZOOM_VIDEO_SDK_NAMESPACE

class RecordingManager {
public:
    RecordingManager(IZoomVideoSDK* sdk);
    
    // Recording control
    bool StartRecording();
    bool StopRecording();
    bool PauseRecording();
    bool ResumeRecording();
    
    // Status
    bool CanStartRecording();
    bool IsRecording() const { return m_isRecording; }
    
    // Called from delegate
    void OnRecordingStatus(RecordingStatus status,
                           IZoomVideoSDKRecordingConsentHandler* handler);
```